A student may want real gains in learning and career success from AI, yet not want those gains to come at the expense of personal growth or integrity. How to get the first without compromising the second is the question taken up by the Claude Academy course named AI Fluency for students.